**Q: What should I watch for in the Compliance API activity feed if I want to know about an organization being deleted?**

Look at `org_deletion_requested` and `org_deleted_via_bulk`, both returned by GET `/v1/compliance/activities`. The first records that deletion of the organization was requested. The second records that the organization was deleted via a bulk operation. They mean different things: one is a request, and the other reports a deletion that took place. Neither adds fields of its own. Each has an `actor` plus the optional `type`, `id`, `created_at`, `organization_id` and `organization_uuid`. You can pass both names in the `activity_types[]` query parameter to narrow the feed to them.